**Python has `transform_schema()` for raw schemas. What do I reach for in Go?**

Use `BetaJSONSchemaOutputFormat()`. When your JSON schema for structured outputs (the Claude feature that makes a response follow a schema you send) is held in a Go map, passing it through that function has the Claude Go SDK transform it. The condition to note is that it belongs to the beta API.

The other way to send a map schema in Go is to set it directly as the `Schema` of `anthropic.JSONOutputFormatParam` in a `client.Messages.New` call. On that route you prepare the schema yourself: set `additionalProperties` to `false` on each object, remove unsupported features, which return a 400 error, and drop keywords that aren't part of JSON Schema, such as OpenAPI's `nullable`.